**Why a token count does not shrink when compaction is requested**

A token count that stays the same after adding a summarization setting is expected behavior in the Claude API. The number always describes the `messages` exactly as you submitted them, not a summarized version. The reason is that `POST /v1/messages/count_tokens` tolerates the beta `compaction` parameter (`{"type": "summarize"}`) in its body but takes no action on it.